Two Claude models can outperform a single model in just two measured arrangements, and adopting either changes the architecture, so it calls for validation at that level. One has a frontier model planning and handing bulk work to cheaper workers, known as the orchestrator. The other leaves the loop to an inexpensive executor model that asks a frontier model for help on difficult decisions. This second arrangement earns its cost under two conditions: a large difference in capability, and an executor that really does ask. It is called the advisor.